**Q: Need the full list of renamed response fields, beta versus no beta header, for Claude API telemetry destinations.**

Four fields differ once a request stops sending `anthropic-beta: telemetry-destinations-2026-08-11`:

| With the beta header | Without it |
| --- | --- |
| `delivery_health.last_error` | `delivery_health.traces.last_error` |
| `delivery_health.last_success_at` | `delivery_health.traces.last_success_at` |
| `delivery_health.last_error_at` | `delivery_health.traces.last_error_at` |
| `id` in a delete response | `telemetry_destination_id` |

The three delivery health fields keep their own names but move one level down, under `traces`. The fourth change concerns the response you get when you delete a destination (the OTLP endpoint that the API sends OpenTelemetry spans to): the identifier there is called `telemetry_destination_id`. Requests that still send the header continue to get the names in the left column.